When the Claude model that a customer wants requires 30-day data retention, the company serving that customer has a beta option. The customer, if eligible, uses a supported model while the safety data sits in a bucket belonging to one of two holders: the serving company or the customer. Only a company with Anthropic's approval can provide this arrangement, which is called Enterprise Frontier Safeguards (EFS).